**Q: Baton's review tools need an OpenRouter key. If I use the setup skill, the key stays out of the chat, correct?**

Correct, according to Baton's marketplace listing. The skill is `baton-key`, part of the Baton plugin for Claude Code. It walks you through two steps: getting an OpenRouter key, and storing it for Baton's review tools. The listing says this happens "without the key ever entering the conversation." Three review tools are named as the ones the stored key is for: `baton_review`, `baton_sift` and `baton_corpus`.